**Checklist for finalizing an MCP Standards Track proposal**

An author whose accepted Model Context Protocol (MCP) Standards Track proposal affects observable protocol behavior needs more than a working reference implementation to reach `Final`. The reference implementation has to pass a conformance scenario, that scenario has to carry the proposal's SEP number as a tag and be merged in the conformance repository, and a traceability file mapping requirements to checks or exclusions has to sit alongside it. These three items come from SEP-2484, created on 2026-03-27, and a proposal missing any of them stays `Accepted`.